A sponsor's medical director plans to leave children and older adults out of an upcoming device study and assumes an age cutoff in the protocol is enough. The NIH-FDA Phase 2/3 clinical trial protocol template, included in the clinical-trial-protocol skill of Anthropic's anthropics/healthcare repository, asks for more. Under Section 5.2 Exclusion Criteria, a protocol that excludes specific populations, such as elderly or pediatric populations, women or minorities, must provide a clear and compelling rationale and justification. That rationale has to establish that inclusion is inappropriate with respect to the health of the participants or the purpose of the research. The template also instructs the writer to include a statement regarding equitable selection or the justification for excluding a specific population. The director therefore writes out why each age group is left out, tied to one of those two grounds.